Before trusting multi-step workflows with his bookkeeping clients, a consultant wants a short list of what can go wrong when one step hands its work to another. He is evaluating Anthropic's Small Business plugin, which has 44 skills across finance, sales, marketing, operations and hiring.

The plugin's chain-seams guide (`shared/chain-seams.md`) names three shapes of defect at these joins, listed "in the order they bite":

1. Two skills, two universes, one number: a figure passes between skills that measure different things.
2. A cadence nobody set: the owner is told something recurs when nothing was scheduled.
3. Times that are wrong by hours: time-zone signals conflict and the printed time is off.

All three appear only when a command runs end to end, so the consultant should test full commands and check each against the list.